**I heard DoorDash's CTO thinks small teams are the thing to optimize in the AI era. Is that right?**

Yes. In his Office Hours interview with Anthropic's Boris Cherny, DoorDash co-founder Andy Fang said there is now "so much more" that a team of 3 to 5 people can do. He suggested treating that small team as the unit to invest in and making it move as fast as possible. His reasoning was that if such a unit can work 3 to 5 times faster, the result is "totally game changing for the org."